**I run a small franchise and only order flyers now and then. Is the Print.com connector for Claude really just for professional print resellers?**

No, resellers are only one of the audiences. Print.com BV, the publisher of the Print.com connector for Claude, names three examples of intended users: a print reseller pricing a job, a franchise business ordering a run of flyers, and a creative professional ordering a banner. Your case matches the second one. Print.com says the connector turns the question "what would this cost and when could it arrive?" into an answer you can act on in a couple of messages.